The focused approach to teaching the AI Fluency Framework is a deep dive into a single competency. The Framework's competencies are Delegation, Description, Discernment and Diligence, and a focused learning experience concentrates on one of them. According to Claude Academy's course on teaching AI Fluency, this approach benefits more experienced students because it provides greater depth.